A release engineer at a logistics company runs `/ultrareview` by hand in Claude Code before each merge. She wants her CI pipeline to do it for her, but a build job has nobody at the keyboard to type a slash command.

Claude Code 2.1.120, released April 28, 2026, added a subcommand for this case: `claude ultrareview [target]`. It ran `/ultrareview` non-interactively from CI or scripts and printed the findings to stdout. Adding `--json` produced raw output. The process exited with 0 on completion and 1 on failure, so a script could check the exit code to see whether the run finished.

```bash
claude ultrareview --json > findings.json
echo "exit code: $?"
```

She can run `claude --version` on the build machine to confirm that it has 2.1.120 or later.